Suppose a teammate has pushed new plugins to a Git repository that you use as a marketplace in Cowork, and you want the latest versions. You have two ways to pull them from the repository. For a manual refresh, select **Check for updates** on that marketplace. To have syncing happen without that step, turn on **Sync automatically**.